**Sourcing new long and short stock ideas**

Finding new long and short investment ideas in a systematic way can draw on several methods at once: screening stocks on numbers, researching a theme, and recognizing patterns. Anthropic packages those three approaches into one skill in its anthropics/financial-services repository on GitHub. That skill, which handles stock screening and idea sourcing, is named idea-generation, and it ships as part of the market-researcher agent plugin.